**Q: Aren't the Organization API endpoints still pre-release? I've been holding off on using them from the Anthropic Python SDK.**

That information is out of date. Version 1.10.0 (2026-09-30) made the Organization API endpoints generally available (GA).

The same release extended the Admin API with Claude Enterprise analytics, spend limits, and RBAC (role-based access control) groups and roles. It also added per-user usage and cost reports to the Admin API analytics, added Plugins and Plugin Marketplaces, and allowed removing a plugin's org-wide installation setting.

One related piece came a version later on the same day: 1.11.0 (2026-09-30) added the endpoint that lists spend limits.